**Questions owners ask about data in Claude's legacy memory**

These answers apply to the small number of Claude Team and Enterprise organizations on the legacy memory experience. The memory synthesis is Claude's summary of key insights across a user's chat history.

*What does an export contain?* Standard conversation history exports include the memory synthesis and chat summaries, with every summary tied to its source conversation. All memory is retained and exportable by admins according to the organization's data retention policies.

*If we disable memory for the organization, is the data gone?* No. The existing synthesis is not deleted, it still shows up in data exports, and Claude can draw on it again if an owner re-enables memory.

*What happens when a conversation goes away?* Its chat summary, stored alongside the conversation data under the organization's retention policies, is deleted with it. The synthesis, which is encrypted at rest, updates accordingly. The same update occurs when a conversation expires under a custom data retention period on an Enterprise plan.

*Can owners reach incognito chats?* Yes, through data exports. A user on any plan opens an incognito chat with the ghost icon in the upper right corner of a chat outside of a project. Such chats stay out of memory and the user's chat history, but in Team and Enterprise organizations they follow existing retention policies and are retained for at least 30 days for safety purposes.

*What appears in audit logs?* On Enterprise plans only, the system logs owners switching org-level memory toggles on or off and applies standard conversation access logging to the synthesis. A user's own memory edits leave no log entry.